**Epiq Access plugin for Claude: described uses compared with listed tool names**

The Claude marketplace on claude.com carries a plugin called Epiq Access, which offers secure, identity-aware access to the Epiq Access platform. Its listing describes the plugin in two ways: through example questions that a user might type, and through five named tools. The table sets four of the described uses beside the tool names that mention the same subject. The pairing follows the wording of the names, since the listing does not state which tool answers which question.

| Described use | Example question | Tool names on the same subject |
|---|---|---|
| Identify active projects and key details | "What's the project number for the Henderson matter?" | `get_my_projects` |
| Identify available workspaces and applications | "What apps do I have access to?" | `get_my_workspaces`, `get_my_applications` |
| Check support issues and status | "Do I have any open tickets?" | `get_my_support_tickets`, `get_support_ticket_details` |
| Discover reports and open dashboards | "Show me my dashboards." | No tool name mentions reports or dashboards |

All five tool names are accounted for in the first three rows. Support is the subject with two ticket-related names, and the second of them refers to ticket details. Workspaces and applications are described together as one use, yet each has a tool name of its own. Reports and dashboards are presented as something the plugin helps users discover and open, and that use appears in the listing's descriptive text only.